**Message Batches API: failing thinking blocks in batch items**

In the Message Batches API, the per-model default for a failed prefix check doesn't apply. The prefix check tests whether the `system` prompt, `tools`, and earlier messages ahead of a resent thinking block are unchanged. A batch item that fails it while `prefix_mismatch_behavior` (a beta setting) is unset gets no error, and the API can drop its failing thinking blocks. That holds even for a model such as Claude Mythos 5.2, which answers the same failure outside a batch with a 400 error.